IT teams that want to handle their organization's Claude plugins from tooling they already run, including release pipelines, have a generally available way to do so. Anthropic announced that admins can use the Plugins API for this work. The offering applies to Claude Enterprise, and within that product it is open to organizations that are eligible.